`ToolBash20250124` and `ToolTextEditor20250728` are examples of the `Tool*` classes in the Claude API Java SDK. They are non-beta types, located in `com.anthropic.models.messages`, the package used by `client.messages()`.

```java
import com.anthropic.models.messages.ToolBash20250124;
import com.anthropic.models.messages.ToolTextEditor20250728;
```

Tool classes for the beta endpoint follow a different naming pattern, `BetaTool*`, and a different package: `com.anthropic.models.beta.messages`, which goes with `client.beta().messages()`.